**Q: Does anyone besides humans read the text I write explaining my MCP tool? I was going to skip it since it's optional.**

The model can benefit from it. The Model Context Protocol (MCP) 2026-07-28 schema defines `description` on a `Tool` as an optional, human-readable description, and clients can use it to improve the LLM's understanding of the available tools. Think of it as a "hint" to the model. Your tool is valid without one, but leaving it out removes that hint.

```json
{
  "name": "list_users",
  "description": "Returns a list of all users",
  "inputSchema": { "type": "object", "properties": {} }
}
```

With this definition, a client can give the model the sentence "Returns a list of all users" to explain what `list_users` does.